At a newsroom, the tools editor keeps a hand-typed spreadsheet of the add-ons Claude has in the copy desk's Slack channel, and it drifts out of date. A developer wants a Python script that prints the current list.

The Claude Tag API (beta, Claude Enterprise organizations only) returns the plugins of a Claude Tag Bundle, which gives Claude tools in the Slack channels and workspaces it is attached to. With an Enterprise Admin API key that has `read:claude_tag` in `ANTHROPIC_API_KEY`, the Python SDK call passes the Bundle's `capp_` ID to `retrieve`:

```python
client = anthropic.Anthropic()

result = client.beta.organization.claude_tag.bundles.plugins.retrieve(
    "capp_011CZkZjLP1cWxj5EtMmdgbq"
)

for plugin_id in result.plugin_ids:
    print(plugin_id)
```

Each entry in `result.plugin_ids` is one plugin's ID. The list may contain plugins that don't load, such as deleted ones.